**Q: A Managed Agents session on Amazon Bedrock shows two ARNs, `environment_id` and `resource_arn`. Is `resource_arn` the IAM role the session uses?**

No. In the session object of Claude Managed Agents on Amazon Bedrock (beta), `resource_arn` is the ARN (Amazon Resource Name) of the session itself, not of an IAM role. It never changes and is at most 512 characters long. It is null for a session that was created without one, so handle that case in your code.

`environment_id` identifies something different. It is the ARN of the sandbox where the session's built-in tools run. The IAM role that the session runs as is set separately in the create-session request, through `execution_identity` or its older name `role_arn`.